A developer working in a language without an official Claude SDK can still offer Claude a tool, such as a weather lookup, through plain HTTP. The call is a POST to `https://api.anthropic.com/v1/messages` carrying the headers `Content-Type: application/json`, `x-api-key: $ANTHROPIC_API_KEY` and `anthropic-version: 2026-10-21`. Its JSON body holds the usual Messages API fields: `model` (for example `claude-opus-5-6`), `max_tokens` and `messages`. Tool definitions are added at that same top level of the body, in an array named `tools`.